# Questions and answers about the Claude Academy discernment study

These answers concern "How people check Claude's work", the Anthropic Education Report of 2026-09-10 on how Claude Academy participants judge the accuracy and relevance of Claude's output.

**How did people end up in the study?**
They accepted an invitation. During the fielding window, the registration email for any AI Fluency course in Claude Academy carried a note, sent to every registrant, that offered an optional research conversation.

**Was the interview a course requirement, or paid?**
It was neither. Taking part was uncompensated and was kept separate from enrollment in the course.

**Were answers matched to what participants had done in Claude.ai?**
No. Responses were not connected to Claude.ai conversation data, to a Claude Academy account or to progress through a course, and the analysis includes no personally identifiable information.

**Did participants struggle to realize that Claude's work needed checking?**
Broadly, they did not. The survey's self-rated confidence results match what the interviews showed about barriers: these participants generally knew when verification was warranted, and the hard part was performing it in areas where they lacked expertise. Lack of domain expertise, not time pressure, was the biggest barrier they named.

**Do the findings describe all AI users?**
They describe this self-selected group, which skews experienced and technical. The authors present the accounts as a catalog of practice in this population and make no claims about prevalence more widely.

**Did an AI write the report?**
A human wrote the paper in full, and AI helped with revising it.